The `thread` field (beta, header `message-threads-2026-08-12`) makes the Claude Messages API store a conversation between requests, and a request that has it may carry no more than 4 prompt cache breakpoints. The top-level `cache_control` uses one of them. Breakpoints that the create request placed on `system` and `tools` use theirs again on each continue request, although a continue request doesn't send those fields. A fifth `cache_control` breakpoint is rejected with a 400 whose `error_code` is `thread_unsupported_request`. Breakpoints that were already sent stay where they are: a later request can't move or remove them.